**Q: For our vendor inventory I need the release stage of Enterprise Frontier Safeguards and the paperwork that governs it. What goes in those two fields?**

For release stage, write beta. For governing terms, Enterprise Frontier Safeguards (EFS) is available under your company's agreement with Anthropic. Examples of such terms are the Internal use only terms, the Commercial Terms of Service (https://www.anthropic.com/legal/commercial-terms) and the Service Specific Terms (https://www.anthropic.com/legal/service-specific-terms). Those three are examples, so check your own agreement for what applies to your company. It may also help to record that only companies Anthropic approves can turn EFS on.